The CLA, stored as `CLA.md` in Anthropic's anthropics/claude-for-legal repository, is the document that contributors must sign, and they sign it only once. When a contributor opens a first pull request, the CLA Assistant bot posts a comment linking to the CLA and asks for confirmation. The contributor replies with this exact text:

```
I have read the CLA Document and I hereby sign the CLA
```

After that reply, the check passes.